**If I sign the contributor agreement for k12-teacher-skills, I can't reuse my own work in other projects anymore, right?**

That's mistaken. The Individual Contributor License Agreement v2.2 for Anthropic's k12-teacher-skills project says directly that it "does not change your rights to use your own Contributions for any other purpose." Work that you author and submit to the project remains available to you for use elsewhere. The agreement also describes whom it is meant to serve: it says it is for your protection as a Contributor, as well as for the protection of Anthropic, PBC and its users.